In Okta, the client that Claude Desktop on 3P signs in with is set up as an AI agent with `Client ID only`; at any identity provider, it must be permitted to connect to the MCP server's service. The app sign-in takes one of two forms: `inferenceIdpOidc` whose `bearerTokenType` is `access_token`, or `bootstrapOidc` using a `clientId` whose ID tokens never reach the gateway. Either way, `scopes` includes `openid`, `profile`, `email` and `offline_access`. This setup is what `oauth.enterpriseManaged` in a `managedMcpServers` entry needs so that nobody presses Connect.